**Worked scenario: a marketplace seller investigates a sales dip**

A marketplace has adapted the merchant agent from Claude for commerce, Anthropic's open-source commerce blueprint, for the sellers on its platform. The same agent could serve a business's internal operations staff. Through its own backend interface it reaches analytics, catalog, inventory, pricing and campaign systems.

**Diagnosis.** A seller of garden tools asks why revenue fell. The merchant agent can explain why a metric moved, name the segment behind the move, and show pace against a comparable period. This marketplace uses the optional *analysis delegate*, which runs read-only queries within a time and size budget. The blueprint's retail example shows the delegate working over a SQL view.

**Cross-check.** The seller opens the daily digest, which lists low stock, slow movers and order exceptions. Suppose pruning shears appear under low stock and hose reels under slow movers.

**Proposals.** The seller asks for three actions:

1. A restock of the shears.
2. A better hose reel listing, written from a product sheet the seller supplies.
3. A campaign draft with audiences, placements and budget.

The session has now touched the territory of four of the agent's five skills: performance insights, inventory and operations, catalog and listings, and marketing campaigns. The fifth, pricing and promotions, covers price changes and promotions.

**Outcome.** Each proposed write becomes a *staged change*, meaning that it is recorded and waiting. The server generates an ID for each, and the seller reviews them as preview cards before anything is applied. Price changes and promotions are staged the same way.